A failed server tool call on the Claude API usually doesn't stop Claude's response. Server tools are the ones Claude runs internally, web search being an example. When one of them hits an error, such as a network issue during a search, the API returns that error inside the tool's result block. In most cases Claude then moves on to another approach or gives the user an explanation. Your code sends no `is_error` result for the failure.